A coding assistant that references an extensive codebase, a customer support system built on detailed product documentation, and a document analysis platform holding a large knowledge base in context share two needs: a lot of context and high throughput. In March 2025 Anthropic said Claude 3.7 Sonnet had become particularly powerful for such applications on the Anthropic API, because tokens read from the prompt cache had stopped counting toward the Input Tokens Per Minute (ITPM) limit. The change behind this claim was called cache-aware ITPM limits.